`claude-opus-4-8` is the model ID for Claude Opus 4.8, which Anthropic released on May 28, 2026 and described at the time as its most capable model. The model offered 128k max output tokens. Its context window was 1M tokens by default on four platforms: the Claude API, Amazon Bedrock, Google Cloud, and Microsoft Foundry. The set of tools and platform features that it supported was the same as on Claude Opus 4.7.